A hotel group's revenue planner feels her guests are not all alike, but she does not know how to divide them into groups that behave differently. Segmentation discovery in the `/explore-data` skill, part of Anthropic's knowledge-work-plugins data analyst plugin, describes how Claude identifies natural segments, which are groups of rows sharing a category value. It starts by finding categorical columns with 3-20 distinct values; in her bookings, a booking channel or room type column might qualify. It then compares metric distributions across the segment values, for example how spending is spread within each channel. It looks for segments with significantly different behavior. Finally, it tests whether each segment is homogeneous or contains sub-segments, since one channel could hide two distinct kinds of guest. She starts the process with `/explore-data <table_name or file>`.